**Choosing where model-written scripts run**

A logistics startup wants Claude to write one script that queries carriers, compares rates and reports the cheapest. The team is debating whether that script must run on Anthropic's servers or could run on its own.

Either is possible. Letting Claude call tools from code, known as programmatic tool calling, is a generalizable pattern with three implementations:

- **Client-side direct execution:** the startup's application runs Claude's code locally. It is the smallest build, but the code is unsandboxed.
- **Self-managed sandboxed execution:** the startup runs the code in its own restricted container. It is safe but complex to maintain.
- **Anthropic-managed execution:** the Claude API feature, which uses the code execution tool (`code_execution_20260120` or later) and leaves no infrastructure to run.

The first two live on the startup's infrastructure. The third requires a supported platform and model.